# Troubleshooting: an exempted local MCP server doesn't appear in Claude Code

**Symptom.** In the Enterprise Admin Console, **Allow local MCP servers** is off (a switch that Claude Code 2.1.335 or later follows). You listed a local (stdio) MCP server under `allowedMcpServers` in the JSON on the **Claude Code** page, but after a new session `/mcp` in Claude Code doesn't show it.

**Cause 1: the Connectors page overrides the list.** Whenever **Allowed plugin MCP servers** is filled in, Claude Code disregards the JSON list and leaves the local server stopped.

**Cause 2: the entry type is wrong.** A local server belongs in a `serverCommand` entry holding its exact command and arguments. As soon as the list contains any `serverCommand` entry, `serverName` entries stop matching local servers.

**Cause 3: the computer's entries were lost.** The console's list replaces an `allowedMcpServers` list in the computer's managed settings rather than merging with it. Copy those entries into the JSON, rewriting local ones as `serverCommand`, and don't add `{ "serverUrl": "*" }` in this situation, since it permits every remote server.

**Cause 4: a plugin path doesn't match.** For a plugin's server, `${CLAUDE_PLUGIN_ROOT}` never matches. Spell out the full path to the plugin's folder, which by default sits in each developer's home folder. Start with `${HOME}` on macOS and Linux. On Windows, use forward slashes and start with `C:/Users/${USERNAME}` when that is the home folder's exact name. The path contains the plugin's version, so a plugin update breaks the match until you edit the entry.

**Also check value types.** `allowedMcpServers`, `deniedMcpServers`, and `disabledMcpjsonServers` must be lists. `allowManagedMcpServersOnly` takes `true` and has an effect only alongside an `allowedMcpServers` list.